**My Claude Code workflow spawns 40 near-identical reviewer agents. Does each one process the system prompt from scratch, or do they share anything?**

They can share. Agents within one dynamic workflow run are able to read each other's prompt cache. Sharing depends on six things matching: model, effort level, agent type, tools, output schema, and working directory. When two agents agree on all six, they build an identical prefix made of the tools and system prompt.

Timing matters too. An agent reads a sibling's cache on its very first request if it starts after that matching sibling's response has begun. To benefit, keep those six settings the same across the reviewers in your script.